One green check in a game-dialogue localization tool's test suite is labeled "no-retention works," and the lead developer doubts that a single call proves much.

Setting up zero data retention (ZDR) for end customers involves two test requests with separate purposes.

The routing test, on the Claude API, shows that traffic lands where intended. It sends one request through each workspace and compares the `anthropic-workspace-id` response header with that workspace's ID. Until ZDR access is on, it uses a model that doesn't require data retention.

The access test shows whether ZDR access is on. It sends one request through the workspace for eligible end customers to a model that the company's terms cover. Companies run it on the Claude API, Claude Platform on AWS, and Claude Models on Google Cloud (Anthropic managed). The developer splits the check in two.